Dispatchers at an air-cargo firm wait on a Claude Fable 5.2 assistant while rebooking shipments, and they complain about the pause. Before choosing a hosting platform for the next version, the developer wants to know where a speedier option exists for this model.

Fast mode is the feature to look at. For Claude Fable 5.2 it is available in Messages API requests on four platforms:

* the Claude API
* Claude Models on Google Cloud (Anthropic managed)
* Claude Models on Google Cloud (Google managed)
* Claude in Microsoft Foundry, for deployments hosted on Anthropic, under the model ID `claude-fable-5-2-fast`

Claude Mythos 5.2, the model with the same capabilities that is open to organizations verified through Anthropic's verification programs, also has fast mode in Messages API requests. Its platforms are listed separately, so a team on that model checks fast mode availability for it.